**Can an API key and a customer token share an environment?**

*Our container image exports `ANTHROPIC_API_KEY` by default. I assumed that adding a Linked billing customer's token would simply take priority.*

That assumption can cost you money. Two kinds of client send the API key instead of the token: the `ant` CLI, and an Anthropic SDK client that reads the token from `ANTHROPIC_AUTH_TOKEN`. Anthropic can then bill you rather than the customer.

Unset the key anywhere a customer's OAuth access token (the credential that bills only that linked customer) is in use:

```bash
unset ANTHROPIC_API_KEY
export ANTHROPIC_AUTH_TOKEN="$CUSTOMER_ACCESS_TOKEN"
```

Linked billing is a feature of Claude Platform OAuth, a Beta Service, and its behavior can change during the beta.